**What does a risk detection finding actually contain?**

*I'm new to Claude Managed Agents and was asked to review a flagged self-hosted agent. Will I just get a warning label, or is there something I can check for myself?*

You get evidence that you can check. Expand the finding and you'll see three labeled parts:

- **What Claude found** describes the act that was flagged.
- **From the transcript** shows the evidence for it.
- **What to do** recommends a fix.

For a support triage agent that followed instructions hidden in a ticket, for instance, the first part would describe that behavior and the second would show the supporting excerpts. The fix in that case is to turn off tools that the agent doesn't need.